**Q: How do I request schema-shaped JSON from `beta.messages.create()` in `anthropic` v1 for Python? It used to take `output_format`.**

Version 1 of the Anthropic Python SDK removed `output_format` from `beta.messages.create()`, `beta.messages.count_tokens()` and batch request params. For structured outputs, the schema now goes under the `format` key of `output_config`. With `Order` as your model class:

```python
client.beta.messages.create(
    ...,
    output_config={"format": {"type": "json_schema", "schema": Order.model_json_schema()}},
)
```

If you'd rather not assemble that dict, the `parse()` helper builds the schema and parses the result for you:

```python
client.beta.messages.parse(..., output_format=Order)
```

The name `output_format` therefore survives on the helper, where it takes a type. It does not accept a schema dict there.